`client.getMediaStream()` in the Zoom Video SDK for web returns `undefined` or `null` when it is called before `join()` has completed. The Zoom plugin's troubleshooting guide (anthropics/knowledge-work-plugins) lists this first among its common issues and fixes it by awaiting the join and only then asking for the stream.

```javascript
// WRONG
const stream = client.getMediaStream();  // undefined!
await client.join(...);

// CORRECT
await client.join(...);
const stream = client.getMediaStream();  // Works!
```